**Glossary: five terms for working with Claude's returned thinking**

**Thinking block.** A piece of Claude's reasoning from an earlier turn. Claude can build on it when your code sends it back exactly as the API returned it.

**Preserved thinking.** The Claude Platform feature that determines which returned thinking blocks a model can use. Nine models have it: Claude Fable 5.2, Claude Mythos 5.2, Claude Fable 5.1, Claude Mythos 5.1, Claude Opus 5.6, Claude Opus 5.5, Claude Sonnet 5.6, Claude Sonnet 5.5, and Claude Haiku 5.5. A cloud platform may list fewer than nine.

**Prefix check.** On models with preserved thinking, the test that `system`, `tools`, and all messages before a thinking block are unchanged. A block that fails it can bring a 400 error, although `prefix_mismatch_behavior` can have the API drop the failing blocks instead.

**Good-standing rule.** The rule under which the API can drop a thinking block made by another account once that account has lost good standing. Unlike a prefix check failure, this drop doesn't fail the request. It covers requests to Claude Fable and Claude Mythos models, Claude Sonnet 5.6, Claude Sonnet 5.5, and Claude Haiku 5.5, in addition to Claude Opus 5.6, 5.5, and 5.

**Managed Agents listing.** The models that have preserved thinking in Managed Agents on a given platform. Wherever such a listing exists, it repeats that platform's Messages API listing. The Claude API and Claude Models on Google Cloud (Anthropic managed) show all nine models for both APIs, and Claude Platform on AWS shows the same seven for both.